**Q: I've already set up another claude-for-legal plugin and described my company there. Corporate-legal can reuse that, right?**

Right. The plugins in Anthropic's claude-for-legal repository share a company profile at `~/.claude/plugins/config/claude-for-legal/company-profile.md`. If that file exists, the corporate-legal plugin's cold-start-interview skill tells Claude to read it and show a one-line confirmation of your name, practice setting, company, industry and jurisdictions. If you confirm, the company questions are skipped, and you can say 'update' to change the shared profile instead. If the file is missing, Claude is told to ask the company questions and write the answers there, following `references/company-profile-template.md` in the plugin root, so that the other legal plugins can skip them.